# How to use three Claude Code commands after the 2.1.304 update

Claude Code 2.1.304 (October 19, 2026) added two guided commands and changed how the VS Code extension presents background work. Confirm your version with `claude --version`, then use the steps below inside a session.

## Teach auto mode about your environment

Auto mode is a Claude Code permission mode. To give it knowledge of where you work, run:

```
/auto-mode-setup
```

The guided setup reads two things: your project and your recent sessions. The release also brought it to Bedrock, Vertex, Foundry, the Claude apps gateway and telemetry-disabled sessions, so those setups can run it as well.

## Check a Managed Agents agent against the security guide

If you have an agent built with Managed Agents, run:

```
/claude-api managed-agents-secure
```

The command sets the agent's settings beside the security guide that Anthropic publishes and compares them. It changes nothing, so the agent's configuration is the same afterwards, and any edits remain a separate step.

## Read what a background sub-agent did in VS Code

Before this release, the VS Code extension streamed each step of a background sub-agent into the chat. Version 2.1.304 replaced that stream with one status line under the sub-agent's Agent card. To see every step, open:

```
/tasks
```

The full transcript is kept there.